**`get_product_details`, `get_listing`, and product families**

`get_product_details`, along with `get_listing`, returns a product family in a backend written by `/scaffold-commerce-agent` (commerce-builder plugin, anthropics/commerce-agents). The family has `options` and `variants`, and every variant has `option_values` and `variant_of`. The table in `docs/backends.md` governs how the platform's model maps onto that shape. The method's docstring states which platform object became which shape and which id a one-variant product carries. `add_to_cart` raises `Unavailable` for an out-of-stock variant and names in-stock siblings. A family past the size limit is split by its leading option.